**Q: Why does Anthropic put filters and other safety controls around Claude at all? Is that central to the company or a side project?**

It is central. Anthropic's stated mission is to create AI systems that are reliable, interpretable, and steerable, and the company describes the safety of its users as core to that mission. The user-facing controls on Claude, such as detection models that flag potentially harmful content and filters that may block a response, come out of that commitment. Anthropic is also open about their limits: it says these features are not failsafe and may make mistakes.